The **Tunnels** page in claude.ai **Organization settings** appears for Owners once Anthropic grants access to Claude Enterprise MCP (Model Context Protocol) tunnels, but it also exists for organizations in the claude.ai research preview. Its presence therefore proves nothing about access, and research preview organizations must still ask before they upgrade. To recognize a research preview tunnel, open its page: it shows a **Beta** badge or **Beta token**, or it has no **Connect tokens** section.